A computer science student wants to watch an agent repair a real bug from start to finish without risking any code that matters.

The Sentry autofix quickstart (anthropics/claude-quickstarts) ships `demo-app/`, an Express checkout service where any cart without a coupon code returns a 500. She copies it into its own repository:

```bash
cp -r demo-app ~/sentry-autofix-demo && cd ~/sentry-autofix-demo
git init -b main && git add -A && git commit -m "Checkout service"
gh repo create sentry-autofix-demo --private --source . --push
```

Once the remaining setup steps are done, she starts the demo with `npm start` and runs `npm run break` in it. She finds the new issue's short ID with the Sentry plugin or in Sentry, then runs `npm run fix -- <SHORT-ID>` in the quickstart directory. A fix takes a few minutes, and Seer, Sentry's root cause analysis, can take five on its own.